Six developers on a mobile team each run their own agent scripts against one repository. Each script has a hard-coded paragraph about branch naming and folder layout, and the paragraphs have drifted apart. Changing a rule means editing six programs.

A CLAUDE.md file suits this team. CLAUDE.md gives Claude project context and instructions, and the Claude Agent SDK injects its content into the conversation. It persists across all sessions in the project, reaches teammates through git like any other committed file, and is discovered automatically without code changes. Default `query()` options already enable the project and user setting sources, so the rules load once the file is in the working directory.

One exception matters: a script that passes an empty `settingSources` array does not load CLAUDE.md. Anyone setting that option explicitly should include `"project"` (in Python, `setting_sources=["project"]`).